The no-token retry is the last step of fallback credit recovery on Claude Platform. Fallback credit (beta, `fallback-credit-2026-07-01`) bills a refused request's retry on another model at cache read prices when the refusal's token is sent. After the retries that carry the token fail with 400 errors, the application resends the original request without it. Doing so gives up the credit, and the request goes through at the normal price. This step is skipped when server tools have run.